**A morning summary that never went out**

Owen, an operations analyst, scheduled a cloud task in which Claude emails a status summary each morning. Today the task finished, but no email left his Outlook account.

The tool's permission in the Microsoft 365 connector is the thing to check. Scheduled tasks in the cloud may wait for approval or finish without tools that are on Always ask, the setting that requires a person to approve each use.

With Always allow on `outlook_send_mail`, Claude may use the tool without asking anyone first. That includes "Automatically approve" mode and some scheduled tasks, such as a cloud scheduled task set to "Automatically approve" or a Claude Code routine. Owen should expect mail to go out unreviewed in that case. On Team and Enterprise plans, an admin must set this tool to Always allow before he can choose it.